**Once a Claude configuration has won the search, aren't the final confirmation runs just a formality?**

They can change the verdict. In an eval-driven cost search, the confirm stage reruns the chosen model, effort and prompt from scratch against criteria registered in advance. In one measured migration on a frontier-hard eval, the winner was selected with 11 of 20. Three fresh runs of the identical configuration then scored 11, 6 and 11. That spread failed the stability clause written into the pre-registered confirm, so the team could not headline the selection round's result. The confirm's number became the headline, and the write-up had to say that the cheaper setup was noisier than the baseline, even though its cost cut held firm.